**The user asked a question and no reply appeared**

A reply can go missing on the client side when the agent answers and, in that same response, also starts a script or a wait. This is possible in Claude Managed Agents sessions with async tools (beta). To improve the odds of hearing about progress while scripts remain open, send a message that asks for a report. The underlying cause is that text in such a response might never be delivered as an `agent.message` event.